**An answer bot trained on mid-2024 material told me I could upload an image file straight to the Claude API. Was that right at the time, and which formats worked?**

It was wrong for that period. According to a reference answer in the Claude Cookbook's retrieval augmented generation (RAG) guide, published July 2, 2024, images had to be provided as base64-encoded content blocks within the `messages` array of the request, rather than uploaded directly as files. The supported formats were JPEG, PNG, GIF and WebP.

The guide's recorded evaluation caught this same mistake. A generated answer listed all four formats correctly but said that files could be uploaded directly, and the judge, Claude 3.5 Sonnet, marked it incorrect for missing the base64 requirement. These details describe the API as of July 2024.